**Tool runner or your own loop? Choosing how to drive `browser_toolset_20260801` in Python**

The Anthropic Python SDK offers two beta routes for the browser toolset, a single `tools[]` entry that stands for many member tools such as `navigate` and `left_click`. Both routes take an instance of your driver (your subclass of the SDK's abstract browser class) in `tools`.

**Choose the tool runner when you want the SDK to handle the loop.** Call `Anthropic().beta.messages.tool_runner(model="claude-sonnet-5-6", max_tokens=1024, tools=[browser], messages=[...])` inside a `with` block that opens the driver, and iterate `for message in runner`. The runner executes browser actions in order, halts them at the first failure or refusal in a turn, and lets the turn's other tools run. Closing the browser stays your job, so the same instance can be reused across runs.

**Choose `client.beta.messages.create()` when you write the loop yourself.** Browser calls are recognizable because each `tool_use` block carries the member in `name` and `"browser"` in `toolset_name`. You answer each with `browser.tool_result(tool_use)`, and you take over the stopping rule. A refusal or failure returns as an `is_error` result, and the later browser actions of that turn must not run, although each still needs a result. Here `message` is the model's reply:

```py
from anthropic.types.beta import BetaToolResultBlockParam

uses = [b for b in message.content if b.type == "tool_use" and b.toolset_name == browser.toolset_name]
results: list[BetaToolResultBlockParam] = []
for use in uses:
    if results and results[-1].get("is_error"):
        results.append({
            "type": "tool_result", "tool_use_id": use.id, "toolset_name": use.toolset_name, "is_error": True,
            "content": "Not executed: an earlier action in this turn failed.",
        })
    else:
        results.append(browser.tool_result(use))
```

Because each skipped result is itself marked `is_error`, every remaining action in the turn is skipped too.